**Where do manual updates for Claude for Android come from?**

*Question:* I assumed Claude's Android app had its own special update procedure from Anthropic, and I've been hunting for it because some of the newest features are missing. Where is it?

*Answer:* Look in the Google Play Store app, which is where Claude for Android gets updated manually. The steps that the Claude Help Center gives for this follow Google's own instructions. In the Play Store, you go through the profile icon at the top right to "Manage apps & device," then tap "See details" under Updates available, and finish with the "Update" button next to Claude for Android.